Migration between hosting options in Claude in Microsoft Foundry moves a workload from Hosted on Azure to Hosted on Anthropic, or the reverse. It takes three steps. First, create a new deployment of the model's other hosting version. Second, change the application so that the `model` parameter carries the new deployment's name. Third, delete the old deployment after traffic has moved to the new one.